A stdio MCP server is a Model Context Protocol server that Claude Code runs as a local process from a configured command. If Claude Code can't connect to one, run that same command yourself in the terminal to expose the underlying error. For the Playwright server, it is:

```bash
npx -y @playwright/mcp@latest
```

Two outcomes are possible. The command may start and wait for input, which shows that the server itself works. Or it may fail, and the error message then names what's missing, such as Node.js or a browser.